Attaching one Google Cloud Storage bucket to a second or third workspace brings the same verification as the first attach did. Under Enterprise Frontier Safeguards (beta) customer-owned storage on Claude Platform, Anthropic looks each time at whether the bucket still has the key it had on activation. The setting being compared is the bucket's default encryption key, which the setup file configures. Keep it as the setup file left it.